**Grasshopper Bank connector for Claude**

Grasshopper Bank is a connector listed in the Claude marketplace on claude.com, where it carries the tagline "Query and analyze your financial data". It takes the form of an MCP server, which here means the component that links Claude to a user's banking data. The listing says that this link enables AI-powered access to account information, transactions and other insights.